Diagnostic log records are the Claude for M365 add-in's own reports, sent when the add-in for Excel, PowerPoint, Word, or Outlook logs a warning or an error. They go to `{your_url}/v1/logs` on every custom OpenTelemetry collector, however it was configured. That includes a collector whose administrator-managed settings document turns traces off. They differ from the `office_agent.*` log records for prompts, model calls, and tool calls, such as `office_agent.user_prompt`, in that they carry no `event.name`.